During Step 4 of the Claude Code Migration Kit, the fixers that patch build errors never run the compiler; they read numbered files named `migration/build-output-rN.txt`, one for each round. The kit's survey build prompt, `prompts/05-survey-build.md`, prefers that a script generate those files by rebuilding whenever the tree changes. A human launches it a single time with `./build_daemon.sh --cmd "[build command]"`, where `[build command]` stands for the project's build command. That script, which acts as the step's referee, is `scripts/build_daemon.sh`.